**The `ant` CLI: three install routes**

The `ant` CLI, Anthropic's command-line tool for the Claude API, can be installed by script, by Homebrew, or from source with Go.

```bash
# Install script: macOS, Linux, WSL
curl -fsSL https://platform.claude.com/install/ant.sh | sh

# Homebrew: macOS
brew install anthropics/tap/ant

# From source: Go 1.26.11 or later
go install github.com/anthropics/anthropic-cli/v2/cmd/ant@latest
```

The script covers macOS, Linux and Windows Subsystem for Linux (WSL). The Homebrew formula is the macOS option. The `go install` route has a version requirement: Go must be 1.26.11 or later.